**Q: I want a progress view showing Claude's words and the file it's composing for my tool. Two separate streams? And do I execute from what I displayed?**

One loop covers both. The `client.messages.stream(...)` helper in the Anthropic Python SDK emits `"text"` events for prose and `"input_json"` events for fragments of a tool's input:

```python
with client.messages.stream(
    model="claude-opus-5-6",
    max_tokens=64000,
    tools=tools,
    messages=messages,
) as stream:
    for event in stream:
        if event.type == "text":
            print(event.text, end="", flush=True)
        elif event.type == "input_json":
            print(event.partial_json, end="", flush=True)
    response = stream.get_final_message()
```

The fragments arrive immediately when the tool sets `"eager_input_streaming": True`. Treat them as display material only. For execution, take each `tool_use` block from `response.content` and read `block.input`, which the SDK has already assembled. Validate that object before running the tool, since the server does not check eagerly streamed input.